**Rollout checklist: minimum Claude Code versions on cloud providers**

Several Claude Code features need a minimum version on cloud providers. Compare each developer's installation with these items before a rollout.

- [ ] **Auto mode with Haiku 5.5:** Claude Code v2.1.293 or later on Amazon Bedrock, Google Cloud (Google managed), and Microsoft Foundry.
- [ ] **Auto mode with Opus 4.6 or Sonnet 4.6:** v2.1.328 or later on those same three providers.
- [ ] **Cross-session messaging** (messages between your own Claude Code sessions): v2.1.248 or later on Amazon Bedrock, Claude Platform on AWS, both Google Cloud offerings, and Microsoft Foundry. It reaches only sessions on the same machine there, a limit that also applies to API key authentication. The operating system baseline is v2.1.224 on macOS and Linux (WSL 2 included) and v2.1.234 on native Windows.
- [ ] **Advisor:** v2.1.300 or later on Claude Platform on AWS and Google Cloud (Anthropic managed). It is deprecated and turns off starting in January 2027.
- [ ] **Claude Code Desktop:** partially supported on all five cloud providers via Claude Desktop on 3P, which runs the Code tab on supported cloud providers. Claude Platform on AWS and Google Cloud (Anthropic managed) need Claude Desktop v19.9903.0 or later.

As an example, a developer on Amazon Bedrock with v2.1.300 meets the minimum for same-machine messaging and for auto mode with Haiku 5.5. That developer has to update to v2.1.328 before using auto mode with Sonnet 4.6.